"Facts versus ideas" is a rule in the style guide of Clinical Trial Forecast, a skill in Anthropic's anthropics/life-sciences repository. It says the reader must always be able to tell a cited fact from the report's own estimate, from an assumption, or from the sponsor's plan. Under this rule, a registered design element is the sponsor's disclosure, and so is a press release's framing. Neither is ever treated as an observed fact.